A yoga studio manager built her summer content calendar weeks ago, got busy with classes, and only now asks for the posts to be scheduled. Some of the dates may already be behind her. Anthropic's Small Business plugin covers this in its social-content-engine skill: before staging anything (scheduling posts without publishing them), Claude is told to compare each scheduled time with the current time, because every one must be in the future. The reason given is that calendars built weeks ago go stale quietly. For any date that has passed, Claude raises it with the owner and asks what to do, in words such as: "The Jul 8 post date has already passed. Skip it or move it?" The manager then chooses whether that post is dropped or given a new date.